**OTLP endpoint requirements for Cowork cloud sessions**

The **OTLP endpoint** field in Cowork monitoring (Team and Enterprise plans) holds the OpenTelemetry collector URL. For Cowork sessions that run in the cloud, the URL must meet these requirements, among others:

- It starts with `https://`.
- It contains no username or password.
- It uses a hostname, not an IP address.
- The hostname has only the letters a to z, digits, hyphens, and dots.
- The hostname resolves in public DNS, and only to public IP addresses.